A teaching assistant ran the one-task check for tau2-bench, Sierra's benchmark for agentic tool use, and the score came back as zero. He assumes his setup is broken and considers reinstalling.

The τ-bench setup guide for Anthropic's "Picking the Right Model" workshop says a zero is not a failure. The smoke test succeeds when the process exits cleanly and prints the `Agent Performance Metrics` panel. With a single airline task scored pass/fail, `Average Reward` will be 0.0 or 1.0 depending on the task draw, and either value is fine, because the test exists to show that the wiring works.

The guide counts the run as a failure in only two cases: the process errors out, or no metrics panel appears. Since his run ended cleanly with the panel on screen, the assistant's setup passed.